Staging and production traffic from a podcast-editing agent look identical in the team's gateway report, which groups Claude API calls by the user field in the request body. Both servers send this:

```json
{"metadata": {"user_id": "cma-server"}}
```

That is the label that self-hosted Claude Managed Agents can put in `metadata.user_id`. It is the same on every server, so the label itself doesn't identify a deployment, its users, or its sessions. Where a call reaches Anthropic, Anthropic can use it to count usage of self-hosted Managed Agents, even if a proxy removed the `User-Agent` header.

To separate the two environments, set `inference.metadata.user_id` on each server to an identifier that you choose, which is sent instead of the label. This applies only where the server sends the field, such as calls to the Claude API, and not on calls to Amazon Bedrock.